**v2.1.285 and v2.19675.0**

Version v2.1.285 is the earliest Claude Code release, and v2.19675.0 the earliest Claude Desktop release for the Code tab and Cowork, accepted by one set of sample managed settings. Later releases of each product also qualify. These minimums belong to the HIPAA settings example in the anthropics/claude-code repository, whose files are meant for organizations that have the HIPAA configuration applied.